**Will my customers get any warning before our app runs into the spending cap they gave it?**

Anthropic emails them twice: when spend reaches 80 percent of the cap, and again at the cap itself. This is part of Linked billing, the Claude API beta that charges your app's usage to a customer's Claude organization, where the spend cap is the monthly US dollar limit on what your app can bill. The messages go to the customer's Admin and Billing members. A $0 USD cap, which refuses every request, is the exception and gets no such emails. Keep in mind that Anthropic doesn't guarantee sending or delivery, and some organizations receive no emails at all.